A marketing agency's operations manager now looks after a growing collection of Agent Skills. One switches on for unrelated requests, and another stays silent when it is needed. Anthropic ties such trouble to the skill's description, whose precision becomes critical as skill count grows: a description that is too broad causes false triggers, and one that is too narrow means the skill never fires. Skill-creator helps tune descriptions for more reliable triggering. It analyzes the current description against sample prompts and suggests edits that cut both false positives (triggering when it shouldn't) and false negatives (failing to trigger when it should). Anthropic notes that output quality, which evals measure, only matters if the skill triggers when it should.